Threads, lofts and sheet metal may be modeled in Claude for Manufacturing when the build succeeds, provided Claude states that the result was not verified. Building from text specs carries its own caveat: path A of `rfq-to-quote` makes the same modeling calls as the drawing route but has not been run. Verification extends only to prismatic features made from a drawing. That boundary is drawn in the plugin's CAD adapter reference, `cad-adapter.md`.